After updating Claude Code, Hassan sees a warning at startup about some of his permission rules. Months ago he wrote path-based rules naming the Write, NotebookEdit and Glob tools for his research lab's notebook repository, and he wants to know what to change.

Claude Code 2.1.210 added a startup warning for permission rules in these three forms:

```
Write(path)
NotebookEdit(path)
Glob(path)
```

The changelog says to use these forms instead:

```
Edit(path)
Read(path)
```

Here `path` stands for the path that a rule covers. Hassan goes through his permission rules, finds each one written as `Write(path)`, `NotebookEdit(path)` or `Glob(path)`, and rewrites it as `Edit(path)` or `Read(path)` with the same path. The warning appears at startup, so the next launch shows him whether he missed any.